**Claude Code died with `Bus error` in the middle of a session. What happened?**

*I'm on Linux with a network home directory. I assumed the program was fully loaded at launch, so the file on disk shouldn't matter afterward, right?*

That assumption doesn't hold for Claude Code. A session keeps reading parts of its executable from disk while it works, well past startup. If the file stops being readable partway through, for example because it was truncated or deleted on network storage, the session crashes, and a Linux shell reports that crash as `Bus error`. Check whether something replaced or removed the binary while you were working, such as an in-place npm upgrade on another machine. Each session's executable has to stay readable until that session ends.